**Design note: three ultrareview failures that newer Claude Code versions handle differently**

Ultrareview is the cloud review that `/code-review ultra` and `claude ultrareview` start in Claude Code. Its behavior in three failure cases depends on the installed version.

**The hint for a fetched base branch.** When you pass a base branch that isn't in your clone, Claude Code fetches it from origin before comparing. If the branch and HEAD still share no commit, the review can be refused with `Could not find merge-base`. Before v2.1.221, the hint suggested `git fetch --unshallow origin` for every fetched base branch. On a complete clone that command fails:

```text
fatal: --unshallow on a complete repository does not make sense
```

The hint now says that the branch was fetched from origin but shares no history with HEAD, and it suggests passing your real base with `/code-review ultra <branch>`. The `--unshallow` suggestion remains for the case where Claude Code can't tell whether the clone is shallow, that is, missing some history.

**Checkouts with no branches.** Before v2.1.221, a checkout with only a detached HEAD led Claude Code to attempt a review of every tracked file, and the upload failed. Claude Code now refuses before the cloud session starts, with `Your checkout has no branches (detached HEAD only), which cloud review can't bundle`.

**GitHub access for pull request reviews.** Before v2.1.248, Claude Code launched a pull request ultrareview without first checking whether a GitHub account was connected to your Claude account or whether that account could read the pull request's repository. It now asks the server both things before creating the cloud session.